Setting up a customer-managed encryption key (CMEK) on Claude Platform on AWS takes place in two systems. The AWS half produces the key: you create an AWS KMS key with either the KMS console or the AWS CLI and copy its ARN. The Claude half uses the key: someone signs in to the Claude Console through AWS, adds the key by its ARN, and attaches it to a workspace. The ARN is the value that passes from the first half to the second. Attachment is permanent, so it can't be undone after confirmation.